**Code review: listing the team's own skills on Claude Platform on AWS**

The pull request adds a shell step that should print only user-created skills through List Skills (`GET /v1/skills`, a beta method of the Claude API reference). The submitted version:

```bash
curl "https://aws-external-anthropic.$AWS_REGION.api.aws/v1/skills?source=anthropic" \
    -H 'anthropic-version: 2026-10-21' \
    -H "api-key: $ANTHROPIC_FOUNDRY_API_KEY"
```

**Comment 1: wrong filter.** `source=anthropic` returns only Anthropic-created skills. The value for user-created skills is `custom`.

**Comment 2: credentials from another platform.** The `api-key` header is how the Microsoft Foundry request authenticates, against `https://$ANTHROPIC_FOUNDRY_RESOURCE.services.ai.azure.com/anthropic/v1/skills`. On Claude Platform on AWS the request is signed with AWS SigV4, using the access key ID, the secret access key and the `x-amz-security-token` header.

**Comment 3: add the workspace header.** List Skills marks three headers as optional: `anthropic-version` (string), `anthropic-beta` (array of AnthropicBeta values) and `anthropic-workspace-id` (string). The standard AWS example request includes `anthropic-workspace-id`, so this step should follow it.

**Comment 4: the other query parameters.** `source` is one of three optional query parameters. The others are `limit`, the page size, and `page`, the pagination token. This step uses neither, so it prints the first page only. Please say so in the step's description or add paging.

Revised version:

```bash
curl "https://aws-external-anthropic.$AWS_REGION.api.aws/v1/skills?source=custom" \
    -H 'anthropic-version: 2026-10-21' \
    --aws-sigv4 "aws:amz:$AWS_REGION:aws-external-anthropic" \
    --user "$AWS_ACCESS_KEY_ID:$AWS_SECRET_ACCESS_KEY" \
    -H "x-amz-security-token: $AWS_SESSION_TOKEN" \
    -H "anthropic-workspace-id: $ANTHROPIC_AWS_WORKSPACE_ID"
```